# Frequently asked questions about beta status in Claude Managed Agents

**Is Claude Managed Agents generally available?**
No. It is in beta, and its API requests therefore need a beta header, the value that enables a beta feature on a request.

**Do I have to set that header myself?**
With the Anthropic SDK, almost never. Calls in the Managed Agents namespaces and in the memory store namespace receive their required header automatically. One call is left to you: listing the files that belong to a session, which is `files.list` filtered by `scope_id`.

**What does `managed-agents-2026-04-01` switch on?**
Eleven features: Agents, Environments, Sessions, Events, Session Resources, Session Threads, Outcomes, Multiagent, Vaults, Credentials and Deployments.

**Memory Stores are missing from that list. Why?**
They have a header of their own, `agent-memory-2026-07-22`. Memory store endpoints are outside what `managed-agents-2026-04-01` covers.

**So does a memory store request carry both values?**
It must not. On memory store endpoints, `agent-memory-2026-07-22` takes the place of `managed-agents-2026-04-01`. It is a substitute for the general header and is sent alone, and a memory store request that carries the pair returns a 400.

**My agent configuration includes skills, and my application uses files. Are those APIs in beta too?**
The Files API and the Skills API have both left beta, so requests to them need no beta header. The exception is the session-scoped listing already mentioned. When `files.list` is filtered by `scope_id`, the request requires `managed-agents-2026-04-01`, even though the Files API as a whole is out of beta.